**Code review question: a teammate wired our Claude Managed Agents approval code to look for a `toolu_...` string and pass it as `tool_use_id`. The field name suggests that's fine. Is it?**

Flag it, because this is a common mistake. Despite the name, `tool_use_id` in a `user.tool_confirmation` event does not take a `toolu_...` ID. It takes the ID of the tool-use event itself, `event.id`, which typically looks like `sevt_...`.

The right value is already on the `agent.tool_use`, `agent.mcp_tool_use` or `agent.custom_tool_use` event that arrived with `evaluated_permission === 'ask'`, so the lookup can be removed. The corrected TypeScript:

```ts
await client.beta.sessions.events.send(session.id, {
  events: [{
    type: 'user.tool_confirmation',
    tool_use_id: event.id, // typically sevt_..., never a toolu_ id
    result: 'allow',
  }],
})
```